**Q: When does MCP elicitation stop being enough?**

Elicitation, in which a Model Context Protocol (MCP) server sends a flat JSON schema and the host renders a native form, suits confirmations, option picks and short forms. Anthropic's `build-mcp-server` skill, from the mcp-server-dev plugin, names four needs that call for escalating: nested or complex data, scrollable or searchable lists, visual previews, and live updates. For any of those it advises moving to widgets built with the plugin's `build-mcp-app` skill, which adds interactive UI rendered inline in chat. A tool that asks the user to choose from a large searchable list, for example, is a widget case.